**One tier config for a production metric and a CI metric**

Watching the 5xx error rate on an insurer's claim status endpoint takes the config below in Claude Academy's AI-native SDLC playbook. It logs at one standard deviation (sigma), lets Claude diagnose with the listed tools at two, and lets Claude propose through two routes at three.

```yaml
metric: status_5xx_rate
baseline: rolling_30d
rules: western_electric
tiers:
  1sigma: { action: log }
  2sigma: { action: diagnose,
            tools: "Read,Grep,Bash(gh run view *)" }
  3sigma: { action: propose,
            routes: [pull_request, runbook:rollback-deploy] }
```

With `metric: ci_test_failure_rate` on the first line instead, it monitors CI tests. The file is `bands.yaml`.